**Is there a fast sanity test for a Zoom Contact Center integration before I dig through everything?**

The Contact Center Web preflight runbook in the partner-built Zoom plugin (Anthropic's knowledge-work-plugins repository) lists three short tests, which it calls quick probes. First, check that the engagement context and status APIs return valid values. Second, confirm that the start/end flow works once, end-to-end, for the channel you are targeting. Third, verify that listener callbacks fire on switch and end events and that they do so without stale state. These probes are step 6 of the runbook, following the setup checks and preceding its fast decision tree for failures.